A game studio's platform engineer wants to see what share of the company's tokens ran in the quicker mode, yet the field for it comes back empty in every row of his report. In the Claude API's Get Token Usage By Dimension endpoint (`GET /v1/organizations/analytics/usage`), `group.speed` is null unless `speed` is in `group_by[]`. Once he adds the grouping, the field gives the inference speed mode of the usage, either `fast` or `standard`.

```bash
curl -G https://api.anthropic.com/v1/organizations/analytics/usage \
    -H 'anthropic-version: 2026-10-21' \
    -H 'anthropic-beta: analytics-usage-cost-2026-08-24' \
    -H "Authorization: Bearer $ANTHROPIC_API_KEY" \
    -d 'starting_at=2026-09-01T00:00:00Z' \
    -d 'group_by[]=speed'
```

He can then compare the token counts of the two modes. The key in the request must have the `read:analytics` scope or be an Admin API key. The endpoint is in beta, and it answers organizations with HIPAA readiness enabled with a 400 error.